Reading how a Zoom Phone user is set up draws on eight APIs: two for the profile (Get a user's profile, Get a user's profile settings), two for line keys (Get device line keys information, Get line key position and settings information), two for audio items (List audio items, Get an audio item), plus List an extension's inbound block rules and List users' phone numbers for a customized outbound caller ID. The Classic OAuth Scopes reference in the partner-built Zoom plugin, in anthropics/knowledge-work-plugins, associates them with the permission `phone:read`.